# How to add MCP connectors to the Claude Office add-ins on a third-party platform

When Claude for Excel, PowerPoint, Word, or Outlook runs through Amazon Bedrock, Google Cloud Vertex AI, Microsoft Foundry, or an LLM gateway, connectors are remote MCP servers. You list them in the Enterprise Admin Console or in the `mcp_servers` key; these steps use the key.

**1. Confirm that each server accepts browser requests.** Calls go from the user's machine directly to the server. No Anthropic service sits between them.

**2. Write one JSON array entry per server.** Only `url` is required: the server's `https` MCP endpoint, which receives every MCP request as a `POST`. Optional fields are `label` (the name in the "Connectors" menu, otherwise the URL's host and path), `headers` (sent with every MCP request, for example a static API key), and `discover` (whether users sign in with OAuth).

```json
[
  { "url": "https://mcp.example.com/mcp", "label": "Research" },
  {
    "url": "https://tools.example.com/mcp",
    "label": "Internal tools",
    "headers": { "X-Api-Key": "sk-tools-xxxxx" }
  },
  { "url": "https://docs.example.com/mcp", "label": "Public docs", "discover": false }
]
```

In order, these entries show OAuth sign-in, a static header, and no authentication.

**3. Deliver the array.** For a single list shared by all users, set it in the manifest, URL-encoding the JSON and putting it after `#` in the manifest URL. For lists that vary by user, return it from a bootstrap endpoint, which supplies configuration to the add-in.